Suppose a Zoom Team Chat user types "/ask What's the weather?" and a bot answers. That AI assistant handles a slash command, and it may integrate an LLM such as Claude or GPT. For those needs, and also for interactive chatbots, cards with buttons and forms, reacting to button clicks or form submissions, and scheduled notifications, the API Selection Guide in the Zoom Plugin's team-chat skill recommends the Zoom Chatbot API.